# Troubleshooting: a cost export from the Usage & Cost Admin API looks wrong

These entries cover a Python script that reads Claude API costs from the `cost_report` endpoint of the Usage & Cost Admin API and writes them to a CSV file.

## The figures are 100 times higher than expected

The raw `amount` value was copied straight into a dollar column. Divide it by 100 first:

```python
amount_usd = amount / 100
```

## Priority Tier spending is absent

This is expected. Priority Tier is billed under a different model, and its costs never show up in the cost endpoints. Changing the date range or the grouping will not bring them in, so mark the report as excluding Priority Tier.

## Some rows have no workspace

A null `workspace_id` is how a cost result identifies the default workspace. Those rows are valid spending. A filter that drops rows without a workspace ID removes the default workspace's costs from the total.

## No CSV file was created

The Claude Cookbook's export pattern gathers one dict per result, from every time bucket on every page, into a list named `rows`. It opens the file only when that list has content, and it takes the column names from the first row:

```python
if rows:
    with open(output_file, "w", newline="") as csvfile:
        writer = csv.DictWriter(csvfile, fieldnames=rows[0].keys())
        writer.writeheader()
        writer.writerows(rows)
else:
    print(f"No cost data to export for the last {days_back} days")
```

An empty `rows` list means that the period returned no results. Increase the date range (`days_back` is the number of days that the export looks back), or check whether the organization has had recent API usage.